**We ship a desktop app and a CLI under one OAuth app. If a person signs in with Claude on a second machine, does the first stay logged in?**

It might not. With signing in with Claude, a Beta Service, a new sign-in can end the person's earlier tokens, including tokens on another device. This applies if both sign-ins have `offline_access` and only sign-in scopes, which are `openid`, `email`, `profile`, and `offline_access`.

The two earlier tokens end at different times. The earlier refresh token stops working at the code exchange of the new sign-in. The earlier access token stops working within a few minutes. Plan for the first machine to find that its refresh token no longer works.